What Claude Tag read-only mode fixes is the problem of people reversing settings that automation wrote. It is an organization setting, part of the Claude Tag API (in beta, for Claude Enterprise organizations only). After it is switched on, claude.ai and Slack refuse most manual changes to Claude Tag, which helps values set by scripts or a Terraform configuration stay in place. The protection is partial: some manual changes remain allowed, such as editing what a Claude Tag Bundle holds. A Bundle gives Claude access to things such as repositories.